Balance sheet balance (abbreviated "BS balance"), cash tie-out, roll-forwards and model-type-specific bugs are the four items listed as "the full model-integrity checks" in one of the Claude for Financial Services slash commands. They form part of a wider audit of a financial model that also looks for problems such as broken formulas and circular references. The command that requests this audit from Claude is `debug-model`, found in the financial-analysis plugin of Anthropic's GitHub repository anthropics/financial-services.